**Checklist before deploying Claude Opus 5.6 on Microsoft Foundry**

- [ ] **Hosting.** Claude Opus 5.6 (`claude-opus-5-6`) is hosted on Anthropic only and has no Azure-hosted version on Foundry. The same is true of Claude Fable 5.2, 5.1 and 5 (`claude-fable-5-2`, `claude-fable-5-1`, `claude-fable-5`), Opus 4.7 (`claude-opus-4-7`), Opus 4.6 (`claude-opus-4-6`), the deprecated Opus 4.5 (`claude-opus-4-5`), Sonnet 4.6 (`claude-sonnet-4-6`), and the limited-availability Claude Mythos 5.2, 5.1 and 5 (`claude-mythos-5-2`, `claude-mythos-5-1`, `claude-mythos-5`). Claude Mythos Preview is a research preview for invited customers on Foundry.

- [ ] **Retention.** Covered Models, a group that includes Claude Opus 5.6, require 30-day data retention. The exception is a customer who qualifies to use them with zero data retention, and the account team answers whether you do.

- [ ] **Data handling arrangements.** Foundry customers can request two. Eligible customers can ask for Legacy zero data retention (Legacy ZDR), which Anthropic must approve. Organizations that handle protected health information (PHI) use HIPAA readiness, for which Claude in Microsoft Foundry is an eligible service if the requirements are met.

- [ ] **First request.** With Microsoft Entra ID authentication enabled on the resource, this Python script tests the deployment through a token provider from `azure.identity`:

```python
from anthropic import AnthropicFoundry
from azure.identity import DefaultAzureCredential, get_bearer_token_provider

token_provider = get_bearer_token_provider(
    DefaultAzureCredential(), "https://ai.azure.com/.default"
)
client = AnthropicFoundry(
    resource="example-resource",
    azure_ad_token_provider=token_provider,
)
message = client.messages.create(
    model="claude-opus-5-6",
    max_tokens=1024,
    messages=[{"role": "user", "content": "Name three sorting algorithms."}],
)
print(message.content)
```

Put your resource name in `resource`. If the deployment has a custom name, use it as `model` in place of `claude-opus-5-6`.